Last month a construction-estimating tool began tagging every Claude API request with a per-contractor ID from Anthropic. The developer opens the next bill expecting the charges to be handled differently now that each contractor is identified, and finds billing working as it did before.

That outcome is expected. The IDs belong to Claude Platform user profiles, records that let Anthropic tell one end customer's requests apart from others', and on their own they change neither billing nor pricing.

Billing is the job of a separate feature, Linked billing. A platform that uses Linked billing identifies the customer to bill by that customer's user profile. If the estimating tool adopts it, a contractor's user profile, with the `uprof_` ID returned by `POST /v1/user_profiles`, is how the tool indicates which contractor to bill, in addition to attributing that contractor's requests.